**Q: scvi-tools is telling me my batch_key isn't found. I suspect I just have the column name wrong. Is it really that simple?**

Your suspicion matches the documented cause. The scvi-tools troubleshooting guide in Anthropic's bio-research plugin attributes a `batch_key` or `labels_key` not being found to a column name mismatch in `adata.obs`, the table of the AnnData object where those keys are looked up. The fix is to list the available columns and then search for similar names, specifically ones containing "batch" or "sample" in any letter case:

```python
# List available columns
print(adata.obs.columns.tolist())

# Check for similar names
for col in adata.obs.columns:
    if 'batch' in col.lower() or 'sample' in col.lower():
        print(f"Potential batch column: {col}")
```